**Legacy Text Completions: which Anthropic tools dropped it**

Text Completions, the legacy Claude API interface, is removed from five tools in the move from API version `2023-06-01` to `2026-10-21`:

- the TypeScript SDK
- the Go SDK
- the Java SDK
- the Ruby SDK
- the `ant` CLI

Newer models and features do not support Text Completions. Code that still calls it through one of these tools should be rewritten against the Messages API as part of the upgrade.